Eight calculation problems make up the sample workload for the calculator tool in the Claude Cookbook "Tool evaluation" notebook (September 10, 2025). Two concern finance (compound interest and a mortgage payment), and the rest cover projectile distance, photon energy, pH, sphere surface area, population standard deviation and the larger root of a quadratic. The prompts usually say how to format the answer, as in "A sphere has a volume of 500 cubic meters. Calculate its surface area in square meters. Round to 2 decimal places." All eight are loaded from `evaluation.xml`.